**Status 500 or higher versus 404 in a data-changing MCP tool**

Status codes from the backing API tell an MCP tool whether a retry by Claude is safe. A code of 500 or higher means the API failed, possibly after saving the change, so Claude shouldn't retry. In the fictional `book_room` tool, 404 means the room doesn't exist and nothing was booked. The tool, written with the MCP Python SDK, raises `ToolError` to mark the result as failed and sends Claude to look up the right ID:

```python
if response.status_code == 404:
    raise ToolError(
        f"No room has the ID {room_id}. "
        "Call find_available_rooms to look up the room's ID."
    )
```